A document-assembly agent for a publishing house sometimes adds a long stretch of content in a single turn, alternating commentary with other blocks. After those big turns, the developer notices that the earlier conversation is not read from cache, although small turns hit reliably.

The Claude API's prompt cache has a 20-block lookback window when it searches for a previous entry. If one turn appends more than 20 positions, the lookback can miss that entry. Automatic caching, the top-level `cache_control` field, places just one breakpoint on the last cacheable block, so it is the wrong tool for such turns. Explicit breakpoints, `cache_control` markers that the developer puts on chosen content blocks, are the fit.

Positions are not always individual blocks. A run of consecutive tool_use blocks collapses to one position, and a run of tool_result blocks does too, so a batch of back-to-back tool calls counts once.